**Endpoint coverage of the OpenAI SDK compatibility layer**

Claude's OpenAI SDK compatibility layer, which lets an official OpenAI SDK send requests to the Claude API, covers one of OpenAI's two generation endpoints. Chat Completions, at `POST /v1/chat/completions`, is served, and the OpenAI Python SDK reaches it with `client.chat.completions.create`. The Responses API, at `POST /v1/responses`, has no support in the layer.